**Q: I assumed every connector that Claude for Manufacturing supports would be declared in the plugin's `.mcp.json`. Isn't that how it works?**

No, only one of them is. The plugin has four supported connectors: Microsoft 365, Oracle NetSuite, Infor M3 and Autodesk Fusion. Autodesk Fusion alone is declared in the plugin's `.mcp.json`; the other three are enabled in Claude. NetSuite and M3 are the two ERP options, and a plant runs one of them. These four are also the only rows in the setup-steps table in `known-systems.md`, a reference file of the `custom-connector` skill, and the only systems that the onboarding skill tests or gives setup steps for.